`risk detection digest email: on` is a line in the startup log of a self-hosted Claude Managed Agents server. Finding it confirms that the servers use the email settings you configured for risk detection alerts. Look for it after the restart that applies those settings. It complements the `check-mail` command, which sends a test email and says whether the SMTP server accepted it.